Once an agent and an environment exist in Claude Managed Agents, a session brings them together. The TypeScript request identifies the environment through `environment_id`, identifies the agent with its type, ID and version, and here also includes `async_tools: { type: "enabled" }`. From the response, the application can read the session's `id` and `status`. The method that does this is `client.beta.sessions.create`.

```typescript
const { id, status } = await client.beta.sessions.create({
  environment_id: environment.id,
  agent: { type: "agent", id: agent.id, version: agent.version },
  async_tools: { type: "enabled" },
});
```